**Creating a Compliance Access Key for a Security posture report that has to name who signed off. Which scopes?**

The key needs `read:compliance_user_data` or `read:org_audit` for `attested_by` to be filled in. The endpoint itself requires `read:compliance_org_data` or `read:org_audit`, so a key holding only `read:compliance_org_data` reads the results but gets `null` for the person. With a suitable scope, the Compliance API returns:

```json
"attested_by": {
  "type": "user_actor",
  "user_id": "user_01WxYzAbCdEfGhJkMnPqRsTu"
}
```

`type` is always `user_actor`, and `user_id` starts with `user_`. Handle `null` anyway. It still occurs when that person's account has been deleted or is being deleted, and when the endpoint does not return who attested for the organization.